Registering a runner for a marathon through a partner site takes several steps: fill in a long form, open the course rules in a second tab, attach a photo, and download a confirmation. A sports-club app wants Claude to do this, and screenshots alone give it little structure to work with.

The browser use tool (`browser_toolset_20260801`), launched on August 19, 2026, drives a browser that the app hosts. On top of screenshot-and-click control, it read the page itself: the accessibility tree, elements, forms, and tabs. It added element references, form input, tab management, and download reporting, which cover the form, the second tab, and the confirmation. File upload was opt-in, so the app has to enable it for the photo.

The launch covered Claude Fable 5, Claude Mythos 5, Claude Opus 5, Claude Sonnet 5, and Claude Opus 4.8 on the Claude API.